The Bird plugin, a communications plugin in the Claude marketplace, has some features that work before the user connects and that need no Bird account. Bird's listing names them: grading any domain's live email authentication, analyzing email headers and DMARC reports (reports related to email authentication), and searching Bird's docs. These features are only a part of what the plugin offers.